**Signed in at the identity provider but given no organization**

A person can pass the agency's single sign-on and still be left out of Claude for Government. There are two causes: none of the tenant's routing rules matches the person, or the rule points to an organization that has been deactivated. Either way they land on the **Almost there** page, with the text "You signed in successfully, but you haven't been added to an organization yet." The tenant administrator's remedy is to look them up in the **Rejected sign-ins** list and create a routing rule that includes them.